Noor keeps the books for her family's hardware store and has just had her weekly vendor check turned into something she can ask for by name. Her nephew, who looks after the store's computers, asks what was actually created and whether it is some special format.

It is not special. The `build-agent` skill in Anthropic's Small Business plugin tells Claude to produce a real skill in the same shape as everything else in the plugin. That shape is a `SKILL.md` file with frontmatter (the header block at the top that holds fields such as `name` and `description`) followed by numbered steps. A `reference/` folder is added if the detail warrants it, so it is optional. The `build-agent` skill itself follows this pattern: it is a `SKILL.md` with frontmatter and seven numbered steps, and it points to files such as `reference/capture.md`.